After a typo sat in the telemetry address for three days, Hana, a platform owner at a retail chain, wonders where the traces from the Claude add-ins went in that time, and whether her authentication token was sent somewhere unexpected.

Claude for M365 (the Claude add-ins for Excel, PowerPoint, Word, and Outlook) refuses faulty addresses for a custom OpenTelemetry collector, such as an invalid URL. From the moment the add-in loads a refused `otlp_endpoint` until a corrected one takes effect, it sends no traces or logs, neither to the customer's collector nor to Anthropic. It also does not send the headers configured in `otlp_headers`.

The metrics and usage events that the add-in sends to Anthropic are not affected. They report that an address was refused, without including the address. This behavior covers both Claude Enterprise organizations and direct-provider deployments.